**I always add `ports: - "9000:9000"` so outside callers can hit a container. Doesn't Claude need that for my tunneled server?**

Claude doesn't need it. The `docker-compose.yaml` in the MCP tunnels quickstart for Claude Platform (research preview) has no `ports` entry on any of its three services: `mcp-proxy`, `cloudflared` and the sample server `hello-mcp`. Claude reaches the sample through the tunnel at `https://echo.<your-tunnel-domain>/mcp` while nothing listens on a public port. The machine does need outbound internet access. One setting that all three services have in common is the restart policy, which is `restart: unless-stopped` in each.